**`size_bytes` on artifact export activities**

`size_bytes` is an optional number field on the `claude_artifact_exported` activity, the record of an artifact export in the Claude Compliance API activity feed (`GET /v1/compliance/activities`). It gives the size of the exported file, measured in bytes. When the size of the file is not known, the field holds null instead of a number.